**Scope and toolset of Anthropic's xlsx skill**

A skill is a folder of instructions, scripts and resources that Claude loads dynamically for a specialized task. The xlsx skill, defined in `skills/xlsx/SKILL.md` in the anthropics/skills repository on GitHub, covers work in which a spreadsheet file is the primary input or output. That includes opening, reading, editing or fixing `.xlsx`, `.xlsm`, `.xltx`, `.csv` and `.tsv` files, building a new spreadsheet, converting between tabular formats, and cleaning messy tabular data such as malformed rows, misplaced headers and junk data. The skill's description rules out five kinds of primary deliverable even when tabular data is involved: a Word document, an HTML report, a standalone Python script, a database pipeline and a Google Sheets API integration.

Within that scope, the kind of task determines the approach.

| Task | Approach |
|---|---|
| Create or edit with formulas and formatting | `openpyxl` |
| Move bulk data in or out | `pandas` (`read_excel`, `to_excel`) |
| Take a quick look at a sheet | `markitdown file.xlsx` |
| Read a model's formulas and its values | two `load_workbook` passes |

The quick-look tool has a limit that the skill spells out. Its output places each sheet under a `## SheetName` heading, and it reads `.xlsm` files too, but it shows no cell coordinates. Claude is therefore told not to plan edits from it.

No installation step comes first. The skill states that `openpyxl`, `pandas` and `markitdown` are preinstalled and tells Claude to write the script and import directly. Running `pip install` is reserved for the case in which an import fails or the `markitdown` command is missing, and then only for the missing package.